To let Claude reuse a website username and password later, check "Save for next time" in the form on the sign-in card, which appears after you give Claude a task requiring a sign-in. With your details typed, select "Continue," pick "Ask every time" or "Always allow," and finish with "Save and sign in" or "Always allow and sign in." The result is a saved login, a beta feature gradually reaching Pro, Max, and Ultra plans in the US. Nothing is saved if the box stays unchecked or you choose "Sign in without saving."